**I'm new to this. If I connect etoro to Claude, is it only for checking my own holdings?**

No, it covers more than your holdings. With etoro's official connector for Claude, you can ask about your own account: your portfolio, your open positions and your balances. You can also ask about market prices, both live and historical, across four asset classes: stocks, ETFs, crypto and commodities. A third area is other investors, since you can ask how Popular Investors on etoro are positioned. A single conversation might move from your open positions to a commodity's price history and then to what Popular Investors hold. All of this is read-only, and the connector cannot place, close, copy or transfer.